One bad server in your configuration can change how an agent handles tools belonging to servers you trust. The reason is that all configured Model Context Protocol (MCP) servers feed into one shared model context. Exposure grows with each addition, since whatever you install next becomes part of the surface the existing servers face. This is what it means to say that the MCP trust domain is cumulative.